**Does the asset-comps competitor research stop at efficacy and safety?**

No. A competitor record in `findings.json`, the Phase 2 file of the asset-comps skill in anthropics/life-sciences, covers considerably more:

- `stage` is the stage in the indication, with region.
- `timeline` gives stated milestones and whether the drug is ahead of, level with or behind the subject asset (the drug being analysed) in development.
- `mechanism` is the detailed mechanism of action.
- `dosing_route` holds dose, frequency and route.
- `limitations` lists practical barriers and patient populations not served.
- `positioning` describes line of therapy and typical patient.
- `commercial` holds publicly reported sales or market share, if the drug is marketed.
- `differentiation_vs_subject` says how it compares to the subject asset.